Every night, a job at a telecom network-diagnostics vendor downloads all of Anthropic's messages to the review team from storage and compares checksums in case one was edited. The developer also assumes that this folder is the full record.

Both habits need adjusting. In Enterprise Frontier Safeguards (beta), these messages are Safety Notices. Each one concerns one or more of your Safety Cases (Anthropic's requests to investigate messages) or your organization as a whole. A notice file lives at `review-notices/<id>.json`, and Anthropic never changes it, so one download per file is enough.

The folder can be incomplete, though, since Anthropic doesn't write every Safety Notice as a file. For the whole set, use the Safety Cases API, which lists them all. That path is for Amazon S3; in Google Cloud Storage, list `<organization ID>/review-notices/`.